A new research associate, Tomás, has the equity-research plugin from Anthropic's anthropics/financial-services repository installed. His senior analyst wants a list of the dates that matter for their stocks this month, and he isn't sure what to type so that Claude picks up the right instructions.

The instructions he needs are in the catalyst-calendar skill, which builds a calendar of upcoming events such as earnings dates, conferences and macro releases for a set of tracked companies. The skill's description lists six trigger phrases: "catalyst calendar", "upcoming events", "what's coming up", "earnings calendar", "event calendar" and "catalyst tracker". Tomás can put any one of them in his request. A plain question such as "what's coming up" for his companies matches the list, and so does asking for an "earnings calendar", so he doesn't have to remember the skill's exact name.